Only the tool definitions stay cached when certain options are flipped between two otherwise identical Claude API requests; the cached system prompt and the cached messages are both invalidated. Two of these options alter the system prompt when they are switched on or off, which explains the loss: web search and citations. A third option produces the same outcome in Claude prompt caching, namely a switch in either direction between standard speed and `speed: "fast"`.